HIPAA readiness and Legacy ZDR (legacy zero data retention) are separate Anthropic data handling arrangements available for Claude in Microsoft Foundry. For an organization that handles protected health information (PHI), HIPAA readiness is the one to use, and adding Legacy ZDR isn't necessary. HIPAA readiness does have exclusions. Claude Code through Foundry is one of them, and the others should be checked before any PHI is sent.